**Is there an API call that logs one of our people out of Claude but leaves them in the org? I don't want to delete anyone.**

Yes. The Claude API's Sign Out User endpoint, `POST /v1/organizations/users/{user_id}/sign_out`, signs a member out of Claude everywhere while leaving their organization membership in place. Its only path parameter is `user_id`, a string holding the ID of the User you want to sign out.

The endpoint is in beta for Claude Enterprise organizations, and each request must carry the header `anthropic-beta: admin-user-sign-out-2026-10-08`. Because the person stays a member, they keep their role and can sign in again right away. You can't target the organization's primary owner or the user that your API key or token belongs to.